**Q: Chat history in the Claude Science desktop app is hosted on Anthropic's servers, so our customer-managed key protects all of it, correct?**

That isn't how the storage works. The app keeps conversation history, files, artifacts, and memory on the member's computer, and Anthropic doesn't host them. Of that material, only what the app sends to Claude reaches Anthropic, and there your customer-managed encryption key (CMEK) covers it.

On the computer, sign-in tokens and the credentials members store for compute and cloud storage are encrypted. The rest of the local folder relies on operating-system permissions, so apply your full-disk encryption and device management policies to it.

The standalone app has closed. Saved work won't be deleted but won't move automatically; add it to Claude at claude.ai/move-claude-science.